**One project under two IDs in a usage or cost report**

A report grouped with `group_by[]=claude_project_id` can show what a team regards as a single project under two different IDs, one beginning `claude_proj_` and one beginning `chan_`. In Claude Platform's Usage and Cost Analytics API, where project reporting is beta (`analytics-usage-cost-2026-08-24`), this comes from a project upgrade. The `claude_proj_` ID still belongs to the classic project, which bundles chats. The `chan_` ID belongs to the project that the upgrade created.